**What's in a row of the social-content-engine calendar, and how does it know which posts need a Canva design?**

The calendar in this skill, from Anthropic's Small Business plugin, has one row per post and seven columns: Date, Channel, Path, Theme, Asset type, Angle and Status. The `Path` column decides whether a row ever touches Canva. The skill's sample rows show values such as "Canva (social)" for an Instagram feed post, "Repurpose of Jul 8 IG" for a Facebook post, and `Text-only` for an email.

Two tagging rules apply. Claude tags every email row `Text-only` before presenting the calendar. It also tags repurposed rows against the asset they come from, so nobody regenerates a design that already exists.